Files written by a podcast show-notes agent keep turning up in whichever folder the developer was in when he started the process. He has been working around it by remembering to change directory first.

That is the default behavior of the `ant` CLI worker for self-hosted Claude Managed Agents (beta). Its `--workdir` flag sets the directory where the worker downloads skills and where tools read and write files. The default is `.`, the current directory. Passing the flag fixes the location regardless of where the command is launched:

```bash
mkdir -p /srv/shownotes
ant beta:worker poll --workdir /srv/shownotes
```

The `mkdir` line comes first because the directory must exist before the worker starts. The example assumes that `ANTHROPIC_ENVIRONMENT_ID` and `ANTHROPIC_ENVIRONMENT_KEY` are already set on the host.